When you search an observability backend for the OpenTelemetry span of a Claude request, you can derive its name from the SDK call. Take the method path, drop `beta` if it is there, and put `anthropic.` in front. In the `anthropic` Python SDK, a Messages API call to `client.messages.create()` shows up as `anthropic.messages.create`. Sending a Managed Agents session event with `client.beta.sessions.events.send()` shows up as `anthropic.sessions.events.send`. Because SDK tracing is a beta feature, these names may differ in another version.